# A bid's timeline under the grant-rfp-writer skill

Anthropic's small-business plugin, in the knowledge-work-plugins repository on GitHub, includes a skill called grant-rfp-writer for grant applications and responses to RFPs (requests for proposals). Its gotchas file, `small-business/skills/grant-rfp-writer/reference/gotchas.md`, sets rules at three points in the life of a bid.

**Before drafting: the go/no-go.** The go/no-go is the decision on whether to pursue an opportunity at all. The organization's capacity to deliver the work is check 4 of that decision, and it comes ahead of fit and the odds of winning. The mistake the file warns against is to bid because the dollar figure is attractive and leave staffing for later. Its reason is that bad performance damages the past performance record, which the file calls the asset that wins everything afterward.

**Before upload: the approval.** With the package complete, the skill has Claude spell out exactly what is going, to whom, by when, and what the organization is committing to. That statement includes the reporting burden that would follow a win. Claude is told to wait for a yes and submit only after receiving one. The submission should go in early enough that portal traffic on deadline day poses no risk.

**On award: the calendar.** The file's example of the wrong response reads, "Award announced, celebrate, close the file." The skill instead directs Claude to enter every reporting date, drawdown deadline (the date by which award funds must be drawn) and renewal date on the calendar, each with lead time.